Novelists work chapter by chapter with a manuscript-editing assistant, all in one long Claude Fable 5.2 conversation. Its developer wants old discussion condensed whenever a chapter is finished, and has written a routine that deletes early messages and splices in a recap. On Claude Fable 5.2, removing or changing earlier messages while sending later thinking blocks back fails the prefix check, the API's test of whether anything before a thinking block has changed, and the request returns a 400 error.

Compaction on demand, a beta feature, is the fit. With the `compact-2026-09-04` beta header, the integration chooses when older turns are replaced with a summary, so a chapter break can be the trigger. It is one of the features that help keep the history append-only for the prefix check. Platform availability should be confirmed before the routine is retired.